Andre, an electrician, has three job offers and a legal pad of scribbled pros and cons. He once watched his sister compare vacation spots with Claude and assumed that the approach worked only for travel.

The Claude app can research and structure comparisons for any decision that weighs multiple options, whether those are destinations, products, investments or job offers. Andre describes the three offers, says what matters most to him, and asks for a spreadsheet that puts them side by side. He could do the same next month when choosing among work vans. When he wants current information from the web, he toggles Web Search on in the chat bar before starting. In the new Claude experience there is no web search toggle, and Claude searches the web when it helps.